**Enum names in Zoom's Android Meeting SDK stay fixed between versions, so my training app can depend on them through upgrades, correct?**

No, the partner-built Zoom plugin for Claude plans for renames. An enum is a set of named constants, and the training/coaching session scenario in the plugin's Android Meeting SDK skill says the app "Uses migration-safe handling for renamed SDK enums across upgrades." In other words, the app is built to cope when an upgrade changes an enum's name. The scenario does not list which enums have been renamed or in which versions. This handling is the third item in that scenario, after breakout room and in-meeting chat flows and lifecycle-event tracking. The plugin lives in the anthropics/knowledge-work-plugins repository.